Pointing a client to protected resource metadata straight from a 401 Unauthorized response was already possible in the Model Context Protocol (MCP) before mid-2025, and it remained possible afterward. SEP-985, the proposal created on 2025-07-16 to align MCP with RFC 9728, removed nothing here: it kept the mechanism that the spec already had, namely the HTTP WWW-Authenticate header. Later revisions may differ from this accepted design, so current requirements come from the MCP specification itself.